The tunnel domain of an MCP tunnel on Claude Platform (research preview) is the parent for the hostnames of your private Model Context Protocol (MCP) servers. Each server you expose gets a hostname under it, for example `docs.<your-tunnel-domain>`. You attach these hostnames to an agent in the Claude Console, or you pass them to the Messages API through the MCP connector.